# A pairing session: why `/v2` appears in Anthropic's Go paths

*Two engineers are moving a Go service from Claude API version `2023-06-01` to `2026-10-21`.*

**Noor:** I expected to change one version number. Why am I editing import lines?

**Teo:** A new major version of a Go module gets a new import path. The first Go SDK release that uses `2026-10-21` is 2.0.0, and it lives at `github.com/anthropics/anthropic-sdk-go/v2`. Every import that begins with `github.com/anthropics/anthropic-sdk-go` needs the new prefix.

**Noor:** Including the packages inside it?

**Teo:** Those too. The `option` package shows where the suffix goes:

```go
// Before
import "github.com/anthropics/anthropic-sdk-go/option"

// After
import "github.com/anthropics/anthropic-sdk-go/v2/option"
```

After the imports are changed, fetch the module:

```bash
go get github.com/anthropics/anthropic-sdk-go/v2
```

**Noor:** Our setup script also installs the `ant` command-line tool with `go install`. It ran without complaint this morning.

**Teo:** It would, and it gave you v1. The path `github.com/anthropics/anthropic-cli/cmd/ant@latest` continues to install the latest v1 release with no error or warning. Go's rule that a module at major version 2 or later ends its path in that version applies to the CLI as well, so its module is `github.com/anthropics/anthropic-cli/v2`:

```bash
go install 'github.com/anthropics/anthropic-cli/v2/cmd/ant@latest'
```

**Noor:** The last piece is a shell script that uses curl and no SDK.

**Teo:** Nothing needs installing for that one. It picks its version through the `anthropic-version` header:

```bash
curl https://api.anthropic.com/v1/messages \
  -H "x-api-key: $ANTHROPIC_API_KEY" \
  -H "anthropic-version: 2026-10-21" \
  -H "content-type: application/json" \
  -d '{"model": "claude-opus-5-6", "max_tokens": 1024, "messages": [{"role": "user", "content": "Hello, Claude"}]}'
```